Multi-tenant infrastructure, regulated-industry constraints, and compliance requirements can change what Claude Code's auto mode classifier ought to see as risky, so they are worth stating as additional context. The classifier should also be told the company's name, its main use for Claude Code (software development, infrastructure automation, or data engineering, for instance), and all GitHub, GitLab, or Bitbucket orgs that developers push to. Add bucket names or prefixes for reading and writing, internal hostnames such as `*.internal.example.com`, and services like CI, artifact registries, internal package indexes, and incident tooling. All of it goes in `autoMode.environment`.